JSON arriving from outside the program should go through `crate::wire` in the Anthropic SDK for Rust whenever that module has the reader; using `serde_json::from_*` to parse it into a `Value` or a caller's type in that situation is a review finding. Values supplied by the environment, a file, the network or the API must likewise not meet `panic!`, indexing, `expect` or `unwrap`. Both count as "Important" under the rules for hand-written code in the anthropic-sdk-rust repository's REVIEW.md.